Waiting 1.2 to 3.2 times as long as `low` effort, on the typical task across DRACO, Humanity's Last Exam (HLE) and Anthropic's physics set, recovered part of the score that `low` gave up. For a lone Claude Opus 5.5 agent, `low` had lost 3.4 points on HLE and 14.0 on physics relative to `medium`, in exchange for 30% and 47% less typical time. The slower setup beat `low` by 2.5 and 11.0 points. It was `medium` effort plus the time-matters sentence and elapsed-time clock.